Public speaking makes Daniel, a volunteer treasurer for a neighborhood association, lose his thread. He wants something to read from for each slide of his annual finance talk, and he expects that the first draft of the wording will need several rounds of changes.

Two features of Brightdeck, a presentation plugin for Claude, fit his case. The first is speaker notes, the text that a presenter consults while a slide is showing: Brightdeck provides them on every slide. The second is refining slide content in a chat-based conversation. If a slide about the repair fund reads too densely, Daniel says so in the chat and works on the content there, message by message. He ends up with slides he has revised through conversation and notes to lean on from the first slide to the last.